"Compaction and preserved thinking" names a concern that affects only some users of compaction on demand, the beta Claude API feature that summarizes older turns upon request. It applies when an application sends thinking blocks back on a model with preserved thinking and, in addition, either keeps recent turns word for word or compacts in the background. An application that does not fit this description can skip the topic.